**Q: I just joined an in-house legal team that has Anthropic's Legal plugin installed. When am I supposed to reach for the triage-nda skill?**

The skill's description, in the anthropics/knowledge-work-plugins repository, names three situations. The first is when a new non-disclosure agreement (NDA) arrives from sales or business development. The second is when you want to screen an NDA for embedded non-solicits, non-competes or missing carveouts, which are the standard exceptions to confidentiality, such as information that is already public. The third is when you are deciding whether an NDA can be signed under standard delegation. In each case the skill classifies the agreement as GREEN (standard approval), YELLOW (counsel review) or RED (full legal review).